Before pinning an effort level, confirm that the model takes it. Support for `low`, `medium`, `high`, `xhigh` and `max` depends on the Claude model, and for certain models the effort setting isn't accepted in any form. Claude for Foundation Models, a beta Swift package for Apple platforms, records this per model in the `ClaudeModel` value. Below, `.high` is valid because the example model lists it, and `auth` is your credential.

```swift
let model = ClaudeModel(
  id: "claude-experimental-x",
  capabilities: .init(samplingParams: false, effortLevels: [.low, .high])
)
ClaudeLanguageModel(name: model, auth: auth, fixedEffort: .high)
```